Memory for Claude can be kept in a separate directory for each user or as keys in a database, and Claude's requests use the same style of path in both cases. The application's handler, the code that executes memory requests, translates those paths into the actual storage. What it translates is the `/memories` prefix, used by the memory tool of the Claude API on Claude 4 and later models.